**`skills_enabled` and `claude_api_in_artifacts_enabled`**

`skills_enabled` records a change to an organization's Claude.ai skills setting, and `claude_api_in_artifacts_enabled` records a change to the Claude API in Artifacts setting. Both are entry types in the `updates` array of a `claude_organization_settings_updated` activity in the Compliance API feed, returned by `GET /v1/compliance/activities`. Their `current_value` and `previous_value` fields are optional and hold a boolean or null.

```json
[
  { "type": "skills_enabled", "current_value": true, "previous_value": false },
  { "type": "claude_api_in_artifacts_enabled", "current_value": false, "previous_value": true }
]
```